Claude Managed Agents provides its own built-in agent toolset, MCP toolsets and custom tools. The client toolsets `computer_toolset_20260801` and `browser_toolset_20260801` are not among them: they are Messages API tools and aren't currently available as agent tools in Managed Agents. A client toolset is one `tools` entry that declares a fixed set of Anthropic-defined member tools, here for computer use or browser use, whose calls your application runs.